An opted-in AWS account on Amazon Bedrock gets zero data retention (ZDR) on everything it sends to the models in AWS's program. That program might leave out some of the models your Anthropic terms cover, which you check later when you review the models and set the retention mode. Because coverage spans the account, use a second account, not opted in, for end customers (your company's customers) who aren't eligible and for your company's own usage. Where an account already serves end customers with Enterprise Frontier Safeguards, pick a different one for ZDR.